**Transcripts belong to sessions, so do the ZDR and HIPAA limits on Claude's self-hosted sandboxes affect only `/v1/sessions`?**

They reach further than that. For self-hosted sandboxes in Claude Managed Agents (beta, header `managed-agents-2026-04-01`), the data handling rules apply to three endpoints:

- `/v1/agents`
- `/v1/sessions`
- `/v1/environments`

Across those endpoints, two statuses hold. Zero data retention (ZDR) is not eligible, except for self-hosted Managed Agents under Legacy ZDR; sessions are stateful resources, and transcripts persist until you delete them. HIPAA is also not eligible, and that applies to all Managed Agents sub-features. So the agents and environments endpoints carry the same status as the sessions endpoint, even when tool execution happens in infrastructure that you control.